**I'm new to Sign in with Claude and keep running into the phrase "sign-in connection." Is that just another name for a login session?**

It's something more lasting. In Sign in with Claude, which is in beta, a sign-in connection is the record of an ongoing link between your app and one user's Claude account. Once the user has signed in with Claude, the connection lets your app get new ID tokens without asking the user to sign in again.

The link isn't under one party's sole control. Your app can end it by unlinking, and the user can do the same from their side. On claude.ai, users find that option in **Settings > Account** under **External apps you signed in to with Claude**.